TCP socket keep-alive is a socket setting that can reduce the impact of idle connection timeouts on some networks when calling the Claude API. Setting it yourself is relevant to a direct API integration. The Anthropic SDK already sets a socket option for TCP keep-alive on its own. The benefit is a reduction on some networks, not a guarantee on all of them.